**Q: How can I prove that Claude Code picked up my AGENTS.md? I ran `/memory` on a teammate's older install and it wasn't listed, so I assumed it failed to load.**

That conclusion depends on the version. On v2.1.280 and later, `/memory` is the right check: run it and look for the path of your `AGENTS.md` among the listed files.

Versions before v2.1.280 behaved differently. Neither `/memory` nor `/context` showed an `AGENTS.md` that Claude had read directly, so its absence on your teammate's machine proves nothing if that install is older than v2.1.280. On such a version, ask Claude in the session what its project instructions say, and compare the answer with the file.